The monthly usage report for a wedding-planning service comes out short: it counts only the first batch of agent jobs, though many more ran. The script makes a single list request and treats the reply as complete.

Results from `GET /v1/sessions`, which lists Claude Managed Agents (beta) sessions, are paginated. The `limit` query parameter controls how many sessions a page holds. Every response includes a `next_page` cursor, an opaque token that fetches the following page when it is passed as the `page` parameter on the next request. The report script should keep requesting pages until `next_page` is `null`, which means there are no more results.

Moving backward uses the same parameter: pass `prev_page` as `page` to get the previous page. On the first page `prev_page` is `null`. Keep `order` the same throughout, because reusing a cursor with a different `order` returns a 400 error.